**Troubleshooting: Claude Code needs too much correction**

**Symptom: you spend much of the session redirecting code that is already written.**
Likely cause: the session opened with a request for code. That is what most people do when they have no workflow, and it pushes course-correcting to later in the task. Follow Explore, Plan, Code, and Commit, so that context gathering and a plan come before any implementation.

**Symptom: Claude is not confident in the result, or its idea of done differs from yours.**
Likely cause: nobody said what "correct" looks like. Claude needs that to be clear before it can be confident in its results. State the success criteria explicitly while the plan is being written.

**Symptom: tests pass, but the feature is wrong.**
Likely cause: the tests are producing false positives. A test suite gives Claude Code something to validate against continuously, and Claude can even write the tests for you. The condition is that you confirm the tests are a reliable source of truth before handing validation over to them.

**Symptom: a problem remains while an approved plan is being executed.**
This can happen in a well-run session. Claude Code does its best to troubleshoot before it treats a plan as finished, yet there are times when you have to step in. Having worked in Plan Mode, where Claude explores and plans without editing files, helps at this point. After execution you still have the context of how the results were reached, and that context helps guide Claude's next decisions.